**Q: We turned Security posture off a while ago, and now I can't find any of our attestations. Were they wiped?**

They are still stored; you just can't reach them on the page. While Security posture is turned off, or not available to your organization, nobody can see or clear attestations or comments on the Security posture page in claude.ai.

During that time Anthropic keeps both parts of each attestation: the fields (the control, its value, the time, and so on) and the comment, which is the written answer saved with it. Turning the feature off is not one of the events that ends storage. That happens when someone clears the attestation or when Anthropic deletes it along with your organization.